**Four misconceptions about overriding an agent for one session**

Claude Managed Agents (beta) lets a session create request pass `agent` as an object with `type: "agent_with_overrides"`, which adjusts the agent's configuration for that session only. These mistaken beliefs about it are easy to form.

*"An override is layered on top of the agent's settings."* It is not. A supplied value takes the place of the agent's value for that field completely. Sending a `tools` list that holds only the one extra tool produces a session with only that tool, so the list has to be the full set that the session should have.

*"Any field can be emptied with `null`."* Just two of the five fields clear without exception: `system` and `skills`. Set either to `null` (`None` in Python); a list field such as `skills` also accepts an empty array. Clearing `tools` or `mcp_servers` works in some cases and returns a 400 error in others, depending on the session's effective skills and tools. Clearing `model` never works.

*"Setting `model` to `null` means use the agent's model."* That request fails with a 400 `agent_model_required` error, because no session can run without a model. Inheritance is expressed by leaving the `model` key out of the object altogether.

*"After an override, the link to the original agent is lost."* The object's `id` names the base agent, and its optional `version` selects a version, with the latest one used when `version` is absent. In the create response, `agent.id` and `agent.version` continue to identify that base agent and version, which makes it possible to trace the session back to where it came from.